**What will a teammate see on screen if they open our Claude organization from a network we haven't allowed? And do admins get a pass?**

With IP allowlisting (beta) on, a person connecting from an address outside the list lands on a page titled **Your current network can't access this organization**.

Admins have no automatic exemption. Organization admins are blocked like other users, and the same goes for owners in a Claude Enterprise organization. To avoid lockout, you can optionally give admins or owners a way back in. That access is narrow: from a disallowed address they can reach only the allowlist settings, and the rest of the organization stays closed to them.